An online furniture store has a Python script that looks up Claude model details, and the team is moving that logic into its TypeScript backend. The developer doing the port wonders whether she has to learn different calls and write her own code to walk through batches of results.

The port is close to direct. The Anthropic TypeScript SDK uses the same method names as the Python SDK for the Claude Models API, the API that reports each model's limits and features. `models.retrieve` fetches one model, such as `claude-opus-4-8` (Claude Opus 4.8), and `models.list` covers all of them. The TypeScript SDK also auto-paginates on iteration: looping over the list result brings in further pages automatically. The Python calls she is porting from, where `client` is the SDK client, are:

```python
m = client.models.retrieve("claude-opus-4-8")
all_models = [m for m in client.models.list()]
```